To review the performance of email campaigns in Poptin, or to look at the segments saved there, a Claude user can rely on a skill that works through the connected Poptin account. This analysis skill comes with Email Campaigns & Newsletters - Poptin, a plugin in the Claude marketplace on claude.com, and its name is `analyze-poptin-email-campaigns`.